Token storage for Zoom OAuth must be encrypted, says the zoom-oauth skill in the partner-built Zoom plugin (anthropics/knowledge-work-plugins). Its rule reads "NEVER store tokens in plain text", and it sets AES-256 as the minimum encryption to use. For a working pattern, the skill points to the token-encryption part of its User OAuth MySQL example, `examples/user-oauth-mysql.md`.